**Sensor logs too big to paste**

A beekeeping cooperative records hive weight and temperature every few minutes. Its developer has been pasting slices of the log into prompts and asking Claude for trends, trimming rows whenever the message gets unwieldy. Follow-up questions mean pasting the rows again.

Two capabilities of the Code Execution tool on Claude Platform fit here. The tool supports file upload, so the log can go in as a file for code to work on. It also supports container reuse, so a later request, such as "now compare May with June", can use the same container again.

The work has four pieces: set up the Code Execution tool, upload the log file, reuse the container for follow-up requests, and write response handling for what the tool returns.